**A workflow run does not block its agent**

A workflow run in Claude Managed Agents (beta) is the server's background execution of a workflow, the multi-agent program that an agent with dynamic workflows enabled has written. Since the server does the executing, the agent that started the run is not held up by it. The agent has two options while the run goes on: keep working on something else, or end its turn. Runs require the `multiagent_20261001` type, so they are not available on Amazon Bedrock.